When Anthropic has verified the identity of a plugin's developer, the Claude marketplace shows the developer tier Verified on that plugin's listing. One listing with this tier belongs to a collection of twelve Canva design workflows made by Automations.app. That plugin is named Canva Design Skills - Automations.app, and the Verified label on it refers to Anthropic's check of the developer's identity.